**Splitting the `content` array of a `search_result` block**

The `content` array of a `search_result` block can hold multiple text blocks, and their size sets how fine citations can be. Supported models such as `claude-opus-5-6` cite slices of whole blocks in the Claude Messages API, so smaller blocks give finer-grained citations.

```json
{
  "type": "search_result",
  "source": "kb://article-1234",
  "title": "Store Policies",
  "content": [
    { "type": "text", "text": "Returns: unused items are accepted within 30 days." },
    { "type": "text", "text": "Shipping: orders leave the warehouse on weekdays." }
  ],
  "citations": { "enabled": true }
}
```

Here a citation can cover the shipping line alone, with `start_block_index` 1 and `end_block_index` 2.